Protected regulated fees, plan mix, and price moves naming the affected lines appear in one merchant portal, whose storefront offers server-authored fee disclosures, a plan matrix, and account context: that is the telecom example. Rate moves over a date window and an occupancy calendar appear in another portal, paired with an itinerary component and date-bound inventory for customers: that is the travel example. Both ship with the open-source Claude for commerce blueprint.